**The acquired company's contracts all sit in Box. Can the integration-management skill read them straight from there?**

Yes, provided the repository is connected. When you run the corporate-legal plugin's integration-management skill (from Anthropic's claude-for-legal) with `--contracts`, it asks whether your contract repository is connected, naming Google Drive, Box, SharePoint, or a virtual data room (VDR) that is still accessible after close. You supply the folder path or folder name for the acquired company's contracts.

For every document it finds, the skill instructs Claude to capture the filename and file path, then read the document and identify the counterparty name, the contract type (taken from the header or subject matter), the text of the assignment clause, the change of control clause text where one exists, and the annual value where the contract states it.